# Plan review: a first draft of a Claude Enterprise rollout plan

An admin shared the opening section of a work-along companion for review. The companion is the rollout plan from the Claude Academy course "Deploying Claude Enterprise with Confidence", available as an editable Word document or a fillable PDF, with a section for each lesson grouped under the five rollout decisions.

**Draft rollout objective**

> Sales tries Claude for outreach. Engineering adopts it broadly. Support explores it when time allows.

**Comment 1: three goals where one belongs.** A Claude Enterprise rollout objective should name a single company-wide ambition, however large or small the company is. Move the differences between Sales, Engineering, and Support into rollout phasing and into the audiences you measure for. Per-unit goals do not belong in the objective.

**Comment 2: nothing here is specific.** Compare the course's fictional company, Pluto. Its aim is for all five business units to use Claude in daily work by the end of the quarter, measured as weekly active usage in each unit. That names a scope, a date, and a measure.

**Comment 3: the constraint half is missing.** Pluto adds "without a single security escalation from Payments & Trust", its financially regulated unit. That clause decides conflicts: if a faster route to adoption risks the escalation, Pluto goes slower. Write down whatever constraint is particular to your own company or teams.

**Comment 4: write for the kickoff.** You can walk stakeholders through this document at kickoff. In later sections, record either the decision or the context you will take to the person who owns it.